Property managers pay for a maintenance-ticket service that uses Claude to sort tenant requests. The vendor has legacy zero data retention (Legacy ZDR), and its engineering lead hopes to move to Claude Opus 5.6 without another round of paperwork.

Because the vendor offers Claude to its own customers, it counts as a platform, and platforms normally must accept the Platform Zero Data Retention terms to use Claude Opus 5.6 under Legacy ZDR. Two situations remove that step. In the first, terms the vendor signed earlier already cover the model. In the second, its Anthropic account team confirms that it has only non-promptable offerings, and those offerings then don't need the terms.

Neither situation removes the eligibility check. The lead should ask the account team to confirm eligibility for the model and, in the same conversation, whether one of the two exceptions holds.